**What the "No formal brand guidelines found" flag means**

A discovery report may carry the line "No formal brand guidelines found — scoring adapted to weight conversational and operational sources higher". Claude is told to add it when triage, the second phase of discovery, yields no AUTHORITATIVE material at all, that category being official, approved brand documentation. With nothing official available, the main evidence for the brand is how it shows up in conversations and working materials, so the ranking changes to reflect that. The changed mode is called adaptive scoring and belongs to the discover-brand skill of Tribe AI's Brand Voice plugin for Claude Cowork.